An on-call engineer copied a JSON snippet for her monitoring dashboard from instructions meant for another AI client. The entry held only a `url`, and when she brought it into Claude Code it failed, even though the address was correct.

The missing piece is the `type` field. Claude Code reads an MCP (Model Context Protocol) server entry with no `type` as a stdio server, meaning a process that runs on the local machine. An entry with a `url` describes a remote server, so a `url` without a `type` fails.

Before adding the entry, she gives it the type that matches the endpoint: `"type": "http"`, `"type": "sse"`, or `"type": "ws"`. Her dashboard's endpoint uses HTTP, so the repaired command is:

```bash
claude mcp add-json dashboard '{"type":"http","url":"https://mcp.example.com/mcp"}'
```

An SSE endpoint would take `"sse"`, and a `wss://` WebSocket endpoint would take `"ws"`.